A kindergarten team lead is checking a colleague's plan in which children only listen to sounds and blend them aloud, with no letters shown. The plan must list a standard, and she wants it to be the right one.

The English language arts reference of the `k12-lesson-plan-creation` skill, included with Claude for Teachers, gives Claude a rule for this: the cited standard matches the skill taught. A hearing/blending lesson that is oral, with no print, cites the phonological-awareness standard family (e.g. RF.2). A decoding/spelling lesson cites phonics (RF.3). A lesson whose scope says "oral identification only" never carries a decode-words standard.

By that rule, the colleague's listening-and-blending plan belongs with the phonological-awareness family. A later lesson in which the children read and spell the words would cite RF.3.